**`redacted_thinking` and `thinking` blocks: three retry types**

`redacted_thinking` and `thinking` blocks from earlier in a conversation are treated according to how a refused Claude request is retried:

- Server-side or client-side fallback takes care of them for you.
- Your own retry with a fallback credit token must resend them unchanged, since removal fails the token's match.
- Your own retry without a token may keep or remove them. Keep them if the fallback model can read them; some models read Claude Haiku 5.5's blocks, for example.